Facing a warehouse with far more tables than anyone could browse, a fund analyst doubts that an automated helper could even find the right holdings data, let alone analyze it. Balyasny Asset Management has reported a case on that scale. According to Chief AI Officer Charlie Flanagan, in an interview Anthropic published on September 17, 2026, an agent on BAMAgent, the firm's internal agent platform, ran a tax-loss harvesting analysis. It explored 90,000 database tables, found the relevant mutual fund holdings data, and built its own weighting system. The firm's team reviewed the output, and Flanagan said the result was more comprehensive than what a traditional approach would have produced. He gave the example when asked what Claude Fable 5 had made possible for the firm.